# How to add `ttlMs` and `cacheScope` to an MCP server's results

These steps follow SEP-2549, "TTL for List Results", a Final Model Context Protocol (MCP) proposal created 2026-04-09. It is kept as a historical record, so confirm the details against the current MCP specification. The proposal defines two caching fields: `ttlMs`, the number of milliseconds for which a result stays fresh, and `cacheScope`, which controls who may cache it.

1. **Find the affected results.** The fields belong on results from `tools/list`, `prompts/list`, `resources/list`, `resources/read` and `resources/templates/list`.

2. **Declare the scope explicitly.** `cacheScope` is required, because no default would be safe for older servers. Stating it prevents user-specific data from being cached unintentionally. Use `"public"` when the response contains no user-specific data and `"private"` when it does.

3. **Put both fields in the result object.** An empty tool list that is the same for all users and fresh for five minutes looks like this:

```json
{
  "tools": [],
  "ttlMs": 300000,
  "cacheScope": "public"
}
```

4. **Skip capability negotiation.** The proposal requires none for these fields, so the server has nothing to agree on with the client before sending them.

5. **Send the same result to older clients.** A client that does not understand `ttlMs` ignores it. MCP result objects permit additional properties through `[key: string]: unknown` on the `Result` base type.

6. **Check what your SDK fills in.** SDK maintainers may add defaults for the TTL and for `cacheScope` to make adoption simpler, but compliance does not oblige them to. If your SDK supplies no defaults, set both values in your own server code.